**My dashboard computes total output as `outputTokens + thinkingTokens` from `ModelUsage` in the TypeScript Agent SDK. That's right, isn't it?**

No, that sum counts the thinking twice. `thinkingTokens` is the number of thinking tokens the model generated, and those tokens are already part of `outputTokens`. Use `outputTokens` alone for the total, and show `thinkingTokens` as a portion of it.

Two conditions apply to the field. It is optional and needs Agent SDK v0.3.257 or later. It also stays absent until a turn has run on a Claude Code version that records it. If you resume a session that started on an older version, the earlier turns are not counted, so the `thinkingTokens` value you get is only partial.